`stop_reason` tells an application whether a background compaction request on Claude Platform (beta) produced a summary. Any value other than `"compaction"` means that it did not, and the request counts as failed. The application then keeps its full history unchanged. In this Python check, `summary` is the compaction response and `sent` is the number of messages the request held; any other stop reason skips the replacement:

```python
if summary.stop_reason == "compaction":
    history[:sent] = [{"role": "assistant", "content": summary.content}]
```